**I need a monthly count of Safety Cases where we missed the deadline. Which field?**

Among Safety Cases whose `status.type` is `closed`, count those where `status.reason.type` is `window_ended`. That value means Anthropic received no valid response within 7 calendar days of `created_at`. The other two values aren't missed deadlines: `responded` says that Anthropic has your team's response, and `ended_by_anthropic` says that Anthropic ended the Safety Case before the 7 days ran out.

Two cautions apply to the report. Anthropic can introduce more close reasons, so accept unfamiliar values instead of failing on them. And while the Safety Cases API (beta, part of the Compliance API) always supplies `status.reason` on a closed Safety Case, a Safety Case file in your cloud bucket can have it set to `null`.